With his charity race over, Ben wants his signup widget to stop reading a connected app. Claude for iOS made it (custom widgets are in beta on Pro, Max, and Ultra), and it's on his iPhone and iPad.

Ben opens the widget in Artifacts, taps "···," then "Permissions," and turns off the switch. Because this is a connected app, he taps "Pause widget and delete data." On the web, he would open the menu on the widget's title, then "Details," then "Permissions." That switch also takes back access to Claude.

The widget stops at once on the device he uses. On others it stops the next time it tries to use the app or Claude, or when he opens the Claude app. It then says "Update in Claude." Taking back a connected app's access also erases the widget's saved data.